**Q: We automate all our infrastructure. Do I really have to click through the Console to make an MCP tunnel?**

No, the Claude Console is just one of three routes. On Claude Platform, an MCP tunnel (the link between a workspace and your private Model Context Protocol servers, in research preview on the Claude API) can be created by hand in the Console, created through the API, or created for you by the Helm chart's setup hook while the chart installs. For an automated pipeline, the API and the setup hook are the two options that avoid creating the tunnel manually. If you deploy with the Helm chart, the hook lets tunnel creation happen during the install itself.